**Reviewing a pull request: the author wrote `Model::CLAUDE_OPUS_5_6` in Rust, copied from our PHP code. Correct?**

That spelling belongs to PHP. The Anthropic Rust SDK names the constant for the `claude-opus-5-6` model in PascalCase, so the line should be:

```rust
.model(Model::ClaudeOpus5_6)
```

The mix-up is easy to make, since PHP and Rust both write `Model::` before the name. Among the Java, PHP, Ruby and Rust quickstarts for the Claude API, Rust is the only one without the upper-case form:

- Java: `Model.CLAUDE_OPUS_5_6`
- PHP: `Model::CLAUDE_OPUS_5_6`
- Ruby: `Anthropic::Model::CLAUDE_OPUS_5_6`
- Rust: `Model::ClaudeOpus5_6`

All four constants select the same model. In Rust, `Model` is imported from `anthropic::types::messages`.